The agri-mcp.tcit.cl connector gives Claude a set of field-work abilities in AGRI, a cloud farm-management platform. As its Claude marketplace listing describes, a user can ask Claude to review and create labor tasks and machinery tasks, to confirm the daily work of a crew, and to register harvest tags and irrigation records. These actions run with the permissions of the connected AGRI user.